Crustdata: B2B Contacts, Prospecting & Recruiting is a plugin in the Claude marketplace on claude.com. It provides people search and contact enrichment, which means adding details such as work emails and phone numbers to a person's record. Its listing names four uses: sales prospecting, lead generation, recruiting and candidate sourcing. The data it supplies covers B2B (business-to-business) contacts, companies, funding and job changes, by CRM list or LinkedIn URL.